**Decision guide: which form of the Create External Storage call do you need?**

External Storage is a bucket in your organization's own cloud account, to which Anthropic writes inference data from each attached Workspace. The beta Create External Storage method registers one. The request takes two forms, depending on how you reach Claude.

**You call the Claude API directly.** Post to `https://api.anthropic.com/v1/organizations/external_storage` and authenticate with `Authorization: Bearer $ANTHROPIC_API_KEY`.

**You use Claude Platform on AWS.** Post to `https://aws-external-anthropic.$AWS_REGION.api.aws/v1/organizations/external_storage`. AWS SigV4 signing takes the place of the Bearer API key. In curl, the options are:

```bash
--aws-sigv4 "aws:amz:$AWS_REGION:aws-external-anthropic" \
--user "$AWS_ACCESS_KEY_ID:$AWS_SECRET_ACCESS_KEY" \
-H "x-amz-security-token: $AWS_SESSION_TOKEN" \
-H "anthropic-workspace-id: $ANTHROPIC_AWS_WORKSPACE_ID"
```

**What the two forms share.** An S3 registration uses the same JSON body in both, along with the headers `anthropic-version: 2026-10-21` and `anthropic-beta: efs-2026-10-01`.

**What success looks like.** The method answers HTTP 200 with an `external_storage` object whose `status` is `{"type": "pending_configuration"}`, meaning the storage isn't verified yet. The remaining fields are `id`, `created_at`, `updated_at`, `display_name`, `provider_config`, `setup_template_version` and `user_profile_id`. An `id` starts with `estrg_`, as in `estrg_01SDCCSbTxrXDpWc1phhtcfK`, with one exception. Through Claude Platform on AWS, storage whose `provider_config.type` is `aws` has its bucket ARN as its ID, in the form `arn:<partition>:s3:::<bucket_name>`.

**When the cloud provider is refused.** A request that can't use External Storage on the provider it chose gets HTTP 400 with the error code `provider_not_allowed`. Read the error's message for the reason before changing the request.